A site reliability engineer at an e-commerce company is asked which internal add-ons account for the team's AI coding usage, and he wants the answer in the monitoring tools he already runs. Claude Code's OpenTelemetry metrics and events report usage and estimated cost, broken down by skill, plugin, agent and MCP server. He can send them over OpenTelemetry Protocol (OTLP) to tools such as Google Cloud Monitoring. Two routes are available. The first is an OpenTelemetry collector. The second is to have the data relayed by the Claude apps gateway, the self-hosted service between Claude Code and Claude on Google Cloud, which provides centralized OpenTelemetry configuration. The cost figures in these metrics are estimates.